**Q: Fixing imports for Claude streaming in Java. Which classes and packages, sync versus async?**

In the Anthropic Java SDK, `messages().createStreaming(params)` returns a different type for each kind of client. A synchronous client gives you a `StreamResponse`, and an asynchronous client gives you an `AsyncStreamResponse`. Both live in `com.anthropic.core.http`. The chunk type is shared: each piece of a message stream is a `RawMessageStreamEvent` from `com.anthropic.models.messages`.

```java
import com.anthropic.core.http.StreamResponse;      // synchronous clients
import com.anthropic.core.http.AsyncStreamResponse; // asynchronous clients
import com.anthropic.models.messages.RawMessageStreamEvent;
```

The synchronous result is declared as `StreamResponse<RawMessageStreamEvent>` and read through `stream()`. The asynchronous result, such as the one from `client.async().messages().createStreaming(params)`, is consumed by calling `subscribe()`.